An administrator who has already enabled terminal login on a self-hosted Claude Managed Agents server has part of another feature ready. The application registered in the identity provider so that developers can log in and use the `ant` CLI is also the one that signs people in elsewhere on the server. Additional setup steps remain before that second use is complete. The place where it applies is the console on the server.